# Building client toolset entries in Python, rule by rule

The helper below builds a `tools` entry for a client toolset on the Claude Messages API. A client toolset, either `computer_toolset_20260801` or `browser_toolset_20260801`, declares a fixed set of member tools that your application runs. The caller passes the names of all members that stay enabled.

```python
def toolset_entry(toolset_type, enabled, disabled=(), defer=False):
    configs = {m: {"enabled": True, "defer_loading": defer} for m in enabled}
    configs.update({m: {"enabled": False} for m in disabled})
    entry = {"type": toolset_type, "configs": configs}
    if not defer:
        entry["cache_control"] = {"type": "ephemeral"}
    return entry
```

**Member values stay small.** Each uses only `enabled` and `defer_loading`, the two fields that `configs` allows. Other fields and unknown member names are rejected. A member missing from both arguments keeps its defaults, the same result as `{}` or a restated default, so `enabled` must be complete when deferring.

**One `defer` flag covers all members.** Under tool search, which loads deferred tools on demand, the toolset expands as one definition. Differing values among enabled members, or `defer_loading` on the entry itself, return an `invalid_request_error`.

**Caching depends on the flag.** Deferred definitions are outside the cached prefix, so a deferred entry gets no `cache_control`. Put the breakpoint on a non-deferred tool instead.

The caller has two duties that the helper cannot check. With `defer=True`, the same request needs a tool search tool that is not deferred. Each toolset may also appear only once: computer and browser together are fine, but a duplicate entry, or another tool named `computer` or `browser` beside the matching toolset, gets an `invalid_request_error`.